**Certificates**, on a Claude Enterprise MCP tunnel's page, is where an Owner checks the tunnel's certificate authorities (CAs) after a setup token is revoked. The Owner compares what is listed there with the CA fingerprints printed from the tunnel's installs, once for each token. The comparison is needed because revocation leaves behind any CA that the token added. Don't expect a forward proxy's CA among them.